**Which Claude API server errors get an exception class to themselves? I assumed every 5xx had one.**

Two 5xx statuses have dedicated classes in the Java, PHP and Ruby SDKs. A 504 maps to `GatewayTimeoutException` in Java and PHP and to `GatewayTimeoutError` in Ruby. A 529 maps to `OverloadedException` in Java and PHP and to `OverloadedError` in Ruby.

For the whole range, use `InternalServerException` (Java, PHP) or `InternalServerError` (Ruby). That class catches every 5xx, including 500, 504 and 529, so it belongs below the two narrower handlers:

```ruby
rescue Anthropic::Errors::GatewayTimeoutError
  # 504
rescue Anthropic::Errors::OverloadedError
  # 529
rescue Anthropic::Errors::InternalServerError
  # 500 and any other 5xx
```

The classes follow the HTTP status, so a 503 lands in the last handler.